**Q: I see Legal Builder Hub has something called auto-updater. I assume that means my community skills get updated silently in the background?**

No, the name suggests more automation than the skill applies. In the Legal Builder Hub plugin from the Claude marketplace, `auto-updater` looks at the community skills you have installed and checks whether updates exist. It then shows you a diff, meaning a comparison of what would change, and it requires your explicit approval before it applies the update. Without that approval, the update is not applied. The skill is meant to run when you say something like "check for updates" or "update my skills".